**Questions and Answers: Provider Verification in the Prior Authorization Review Skill**

*Which tools check the provider?*
In the prior-auth skill from Anthropic's anthropics/healthcare repository, the NPI MCP Connector does this work. An NPI is the ordering provider's 10-digit identifier. The connector offers `npi_lookup_provider(npi="...")` and `npi_verify_credentials(...)`, covering credentials, specialty, license state and active status.

*When does the lookup run?*
It runs in Step 2 of the Intake & Assessment subskill, in parallel with the ICD-10 diagnosis code validation and the CMS coverage policy search, an arrangement chosen for efficiency. Each connector call has a message before and after it. Claude is told to display "Verifying provider credentials via NPI MCP Connector..." and then call:

```python
npi_lookup_provider(npi="[provided_npi]")
```

Success is reported as "NPI MCP Connector completed successfully - Provider verified: Dr. [Name] ([Specialty])".

*Is the lookup ever skipped?*
Demo mode skips it, and that mode needs a recognized demo NPI together with a member ID from the skill's sample data. It then bypasses the NPPES lookup (the normal NPI check) alone, sets `provider_verified = True` and fills in placeholder provider details. Every MCP server must remain connected, and the ICD-10 and CMS Coverage calls still happen. A demo NPI paired with any other member ID gets a normal NPPES lookup, a safeguard against demo mode switching on accidentally in production.

*What if the NPI is not found or inactive?*
The reviewer is offered a retry with a corrected NPI, the option to continue, or the option to abort. Continuing, or failing verification, stores `provider_verified = False`. Per the skill's decision-logic file, `rubric.md`, an unverified provider leads to PENDING status and a request for credentialing documentation.